A drone-survey firm's Java service can't get Claude's JSON into a `FlightSummary` object, although the field names match perfectly. The class sits inside `ReportService`, declared simply as `class FlightSummary`.

The missing word is `static`. For structured outputs, where Claude's response follows a schema derived from a class, the Claude Java SDK relies on the Jackson Databind library (`com.fasterxml.jackson.databind`) to deserialize the JSON into class instances. Jackson is unable to instantiate a non-static inner class, so such a class can't act as the schema class.

Two declarations work. The developer can move `FlightSummary` out to be a top-level class, or leave it nested and mark it `static`:

```java
class ReportService {
    static class FlightSummary {
        public String site;
        public String findings;
    }
}
```

`FlightSummary.class` can then be passed to `outputConfig(Class<T>)` when building the request.